On the Claude SMB Tour, Anthropic's half-day workshops for small business owners, what closed the gap in AI fluency (the ability to understand and use AI well) was time on the keyboard with someone nearby to help, according to Lina Ochman, Head of U.S. SMB. She wrote in September 2026 that once an owner built a first workflow, they felt empowered to keep building and, in turn, to deploy production agents. For most, a few hours of guided practice was all it took to move beyond a chatbot and run multi-step tasks.